**Is `mcp-method` the same header as `Mcp-Method`?**

A header name that arrives as `mcp-method` identifies the same header as `Mcp-Method`, because both clients and servers of the Model Context Protocol (MCP) MUST ignore letter case when comparing header names, in line with RFC 9110. That tolerance does not extend to what follows the colon: a value, a method name for instance, is read with its case intact. Together these form the case sensitivity rule of the Streamable HTTP transport in protocol version 2026-07-28.